A home-lab hobbyist has `claude-haiku-5-5` check router and camera admin pages. Some addresses carry a login inside them, and saved reports open as `file:` links. He assumed that addresses were cleaned up on the way to Claude.

The SDK browser toolset (beta, Python and TypeScript) doesn't parse URLs. Claude reads each tab's URL, each download's URL and the URL returned by `navigate` just as the driver, the code operating the browser, wrote them. A username or password in a URL gets through. So does the path of a `file:` URL, and so do the contents of a `data:` URL.

The SDK applies only three adjustments: line breaks and other control characters become spaces, the ends are trimmed, and each URL is cut at 4,096 characters. Anything else he wants removed has to be stripped in the driver before it reports the URL.